**Q: I run a local service business and I'm new to ads. What audience tweaks does the ad-manager skill think are actually worth making?**

The Change Playbook of the ad-manager skill in Anthropic's small-business plugin lists three targeting changes as worth doing. The first is narrowing geography to the area you actually service. The playbook calls money spent on people 90 minutes outside the service radius pure waste, and the single most common fixable leak in local accounts. The second is excluding existing customers from acquisition campaigns. The third is widening an exhausted audience when frequency is above 4, on the view that "a broader audience beats a new creative on a burnt one." The playbook rates targeting changes as higher risk than budget changes, and each needs your approval first.